# Claude Managed Agents in the Anthropic.Bedrock package for C#: a release history

Support for Claude Managed Agents (abbreviated CMA) reached the Anthropic C# SDK's Anthropic.Bedrock package in stages during 2026, and each stage has its own version number.

The first step was version 0.3.0 on 2026-04-08, which added API support for Claude Managed Agents. About two weeks later, 0.6.0 (2026-04-23) brought CMA Memory, released as a public beta. Version 0.8.0 (2026-05-06) extended the support to Managed Agents multiagents and outcomes, webhooks, and vault validation. Managed Agents deployments and environment variable credentials followed in 0.10.0 on 2026-06-09.

A distinct entry came much later. Version 1.1.0, dated 2026-12-01, added support for Claude Managed Agents on Amazon Bedrock. The 0.3.0 entry named Claude Managed Agents without a platform, while the 1.1.0 entry named Amazon Bedrock explicitly, so 1.1.0 is the release to look for when a C# application needs Managed Agents on Bedrock.

Between 0.10.0 and 1.1.0 the package picked up other API features. On 2026-07-16, version 0.11.0 added support for dreaming and for MCP Tunnels. On 2026-08-19, version 0.12.0 reported that the Files API and the Skills API had become GA (generally available), and it added two toolsets, one for computer use and one for browser use.

The maturity labels differed across these releases: CMA Memory was announced as a public beta in April 2026, whereas the Files and Skills APIs were announced as GA in August 2026.